**Checklist: before you schedule a job against the remote session list**

Remote sessions are the Claude app and agent sessions that the Compliance API returns through its cloud endpoint family. Work through these checks before automating calls to it.

- **Organization type.** The endpoints are available only to Claude Enterprise organizations, and coverage of some products is in beta.
- **Credential.** Use a Compliance Access Key with the `read:compliance_user_data` scope. An Admin API key (`sk-ant-admin01-...`) receives 403 Forbidden.
- **Endpoint.** `GET /v1/compliance/apps/sessions/remote` gives metadata. A transcript takes a separate call per session to `GET /v1/compliance/apps/sessions/remote/{session_id}/messages`.
- **Request budget.** Both endpoints count against the shared Compliance API rate limit and against a second budget specific to these endpoints.
- **Organization scope.** Without `organization_ids[]`, the list spans every claude.ai organization the key can read. Up to 500 values narrow it.
- **Time window.** Use the `created_at` range operators `gte`, `gt`, `lt`, and `lte` with RFC 3339 timestamps.
- **Paging.** The default `limit` is 100 and the maximum is 500. Under the default `order_by=created_at`, the newest sessions arrive first. The job is finished only when `next_page` is `null`.

This request asks for the sessions created in June 2026 in a single organization:

```bash
curl --fail-with-body -sS -G \
  "https://api.anthropic.com/v1/compliance/apps/sessions/remote" \
  -H "x-api-key: $ANTHROPIC_COMPLIANCE_ACCESS_KEY" \
  -H "anthropic-version: 2026-10-21" \
  --data-urlencode "organization_ids[]=$ORG_ID" \
  --data-urlencode "created_at.gte=2026-06-01T00:00:00Z" \
  --data-urlencode "created_at.lt=2026-07-01T00:00:00Z" \
  --data-urlencode "limit=500"
```

If the response contains `"next_page": "page_AAEfMk93cXpYdGxrZXk"`, repeat the request with `--data-urlencode "page=page_AAEfMk93cXpYdGxrZXk"` added.